Before any output goes live on one enterprise marketing platform, it gets validated. Claude assists by checking brand compliance, validating accessibility against WCAG 2.2 and reviewing content against rules each customer defines. Earlier, when a customer is onboarded, Claude works through component libraries, design system documentation and brand guidelines and extracts structured rules for later execution. The platform is Gradial, the subject of Anthropic's case study on marketing execution with Claude Opus 4.7.